Between centrifuge spins and incubation steps, a graduate student in microbiology has gaps of five or ten minutes and almost never a free hour. He has abandoned long lecture-style training before, partly because of the length and partly because he only watched and never tried anything.

The Claude Academy course AI Fluency for Scientists (beta) suits a day like his. Each lesson takes 2 to 7 minutes, so a single lesson fits into a short wait. Most of the lessons are hands-on exercises done in Claude, which means he should have Claude open while he works through them. Lesson 39, for example, is listed at 3 minutes and has him send Claude a prompt, challenge the answer and save the result. The whole course is 40 lessons and about 3 hours.